**Step 3, the code exchange**

The code exchange is Step 3 of Sign in with Claude (beta). It starts right after a callback passes its checks and holds a `code`, since that code works once and expires after 5 minutes. The back end sends three things to `https://auth.claude.com/v1/oauth/token`: the code, the Proof Key for Code Exchange (PKCE) code verifier stored at the start, and its client assertion, a short-lived JWT from its identity provider. A public client has no assertion, and an app with a client secret sends that instead. The response delivers the ID token to the back end without touching the browser.